Before an action from Claude runs in a Claude Code auto mode session, it can be checked first. For a user whose requests go to Claude Models on Google Cloud (Anthropic managed), where Anthropic runs the Claude API and the user reaches it via a Google Cloud project, Claude Code by default sends the checking work to that same provider. These pre-execution reviews are the auto mode checks.